An intern at a gardening-advice service uploaded the wrong image file as the app's icon, saw a dialog box pop up, and canceled it in a panic. He now asks whether customers are looking at his mistake.

They aren't. On a live Linked billing app, part of the Claude Platform OAuth beta, uploading or removing a logo on the **Appearance** tab of the Claude Console opens a dialog box, and canceling it leaves the logo unchanged. To replace the logo properly, someone uploads the right file there and clicks **Send to review**. The new logo takes effect once saved, the status reads **In review**, and new connections are limited to the app's test users until Anthropic approves. Organizations that Anthropic invoices for API usage are the exception, since no change to their app starts a review.